The OAuth app that Aisha registered with a CRM vendor has a new secret. Her sales assistant reaches the CRM through an MCP server, and the stored copy of the app's secret is now out of date.

She can replace it with the Claude API's beta Update a Credential endpoint (`POST /v1/vaults/{vault_id}/credentials/{credential_id}`). In an MCP OAuth vault credential, the client secret sits under `auth.refresh.token_endpoint_auth`, which has two types: `"client_secret_basic"` for HTTP Basic authentication at the token endpoint, and `"client_secret_post"` for POST body authentication. Each takes an optional `client_secret`, which is 1 to 512 characters for `client_secret_basic`.

```json
{
  "auth": {
    "type": "mcp_oauth",
    "refresh": {
      "token_endpoint_auth": {
        "type": "client_secret_basic",
        "client_secret": "new-client-secret"
      }
    }
  }
}
```

The credential must already use one of these two types, and it keeps the one it has.